While linking an outside service to Claude, a user may want to register or return using their Claude account, or may have some other login for the service. The first case calls for **Continue with Claude**, which handles both signing up and signing back in. Every other login goes through **Use a different login**. Both options belong to the **How do you want to sign in?** prompt, which can appear during the sign-in step of adding a Claude connector.